**Ran `run_eval.py` from the claude-cookbooks content moderation cookbook. Where's the output?**

Look in `evaluation/results.json`. The script `evaluation/run_eval.py`, which is run from `capabilities/content_moderation/` in the anthropics/claude-cookbooks repository, writes its results to that file. The run checks the full moderation pipeline against the labeled samples in all three domains and compares each decision to its expected label. Don't confuse the results file with `evaluation/compiled/`, a separate location that caches what Claude compiles on first run for the two domains other than ad_creatives.